**Q: I turned off MCP file downloads in Claude Desktop on 3P, so no file from any connector gets saved, right?**

Not quite. A file that arrives inside a tool's answer, as from Google Drive or Microsoft 365, is saved whatever value `mcpFileDownloadsEnabled` has. Setting it to `false` does not stop that case.

The key (boolean, since 19.28495.0) covers the `http` entries of `managedMcpServers` and saves files that their tools return so Claude and the user can open them. With it on, recent versions ask before the first file from each server, and from then on tool policy and permission mode decide. A hostile server can hide instructions in the files Claude reads.